An extraction pipeline that forces one named tool in order to get data in a fixed shape needs a new approach on Claude Opus 5.5/5.6, Claude Sonnet 5.5/5.6, Claude Fable 5.1/5.2 and Claude Mythos 5.1/5.2. It can switch to structured outputs, or it can send `tool_choice: {type: "auto"}`, tell the model in the prompt to call the tool, and set `strict: true` so that the arguments are schema-valid. Keeping `{type: "tool", name: ...}` or `{type: "any"}` yields a 400, in Batches and `count_tokens` too: `tool_choice: type "tool" and "any" are not supported for this model.`